A developer on a recipe-planning service writes Go code that calls Claude from a dozen handlers. Some settings should hold for every call, while others matter to one handler only, and she has started building a wrapper struct to track both.

The Anthropic Go SDK already separates the two through the functional options pattern. Each function in the `option` package returns a `RequestOption`, a closure that mutates a `RequestConfig`. Handing an option to `anthropic.NewClient(...)` applies it to all of that client's requests. Adding it after the params of one call affects that call.

```go
client := anthropic.NewClient(
	option.WithHeader("X-Some-Header", "custom_header_info"), // every request
)

message, err := client.Messages.New(ctx, params,
	option.WithRequestTimeout(20*time.Second), // this call only
)
```

Here `params` is an `anthropic.MessageNewParams` value, and the option package is imported from `github.com/anthropics/anthropic-sdk-go/v2/option`.